**Two options for getting files out before cleanup: live container or volume? And how do I find the volume? This is self-hosted Claude Managed Agents.**

Either route works. While the session's container or pod is still running, you can copy the files from it directly. Otherwise, locate the session's `/workspace` volume and mount it read-only. The name depends on your platform:

- Docker Compose: `<project>-ws-<session-id>`
- Kubernetes: `workspace-<sandbox-name>`

The Compose name is built from the session ID, while the Kubernetes name uses the sandbox name. Pausing an agent ends the sandboxes of its sessions, idle ones included, so after a pause expect to use the volume. For either route, pick a copy tool that doesn't follow symbolic links, such as `tar`.